Claude 3 Haiku beat Gamma's previous large language model (LLM) on output quality in the presentation company's own evaluations, according to co-founder Jon Noronha. "In our evaluations, Claude 3 Haiku exceeded our previous LLM on output quality, in spite of being significantly more cost-effective for our business," he said in Anthropic's customer story. The results surprised the team, since Noronha had gone in expecting only similar quality at a lower cost.